Quotes at a commercial print shop are drafted by Claude, reached through Microsoft Foundry (hosted on Anthropic). The developer already reuses a stored price list across requests. A colleague whose project runs on the Claude API suggests copying her design, in which an agent finds the same documents waiting in its sandbox.

That design relies on Files API support in Managed Agents, which mounts uploaded files in a session's sandbox. Microsoft Foundry (hosted on Anthropic) has no Managed Agents entry for the Files API. Only the Messages API is listed as Available there, on all models. The Claude API, Claude Platform on AWS, and Claude Models on Google Cloud (Anthropic managed) list both.

On Foundry, the print shop's developer keeps to Messages API requests and refers to each upload by its `file_id` in a `document`, `image` or `container_upload` block.